Ahead of the draft, a professional sports franchise raises one analyst's monthly Claude cap every few days. The helper script looks up the old cap, removes it, and creates a fresh one, which takes three calls per change.

A single call does the job. `POST /v1/organizations/spend_limits`, part of the Spend Limits API for Claude Enterprise organizations, is an upsert keyed on the `(scope, period)` pair. If the analyst already has a per-user override for that period, the new value overwrites it in place. The only supported period is `monthly`.

With the Python SDK and an Enterprise Admin API key that has `write:spend_limits`:

```python
import anthropic

client = anthropic.Anthropic()

client.beta.organization.spend_limits.set(
    scope={"type": "user", "user_id": "user_01AbCdEfGh"}, amount="90000"
)
```

Dropping the extra calls also helps with the limit of 60 requests per minute that all eight Spend Limits endpoints share per organization.